**Q: We're building a customer support agent and have nothing to do with fraud. Is the MongoDB Atlas recipe for Claude Managed Agents any use to us?**

Yes. Fraud review is only the worked example in that Claude Cookbook recipe, and its patterns are vertical-agnostic. Swap the MongoDB collection and the agent's tools, and the same shape serves a support, research or operations agent. What carries over is the structure: a data path to Atlas that keeps the database credential out of the agent context and sandbox; vector, full-text, hybrid and graph retrieval exposed as custom tools; the native `requires_action` pause in Claude Managed Agents, which holds risky decisions for a human; and one cluster acting as system of record and audit backbone.